When an organization's policy cannot be read in Claude Code, the security default treats it as a policy in force. The same fail-closed rule covers provenance, which is taken from the pinned `e.provider` on the event. Policy is fetched with `$.settings.read({ source: "policy" })`, and a single such read serves a whole burst of tool calls. The managed settings behind these decisions are read by `hooks/policy/`, while the hooks module lives in `hooks/register.ts`. Both paths belong to the sec-default mod in the anthropics/claude-code repository.